Any supported Claude model, from `claude-fable-5-2` to `claude-sonnet-4-6`, can have parts of its conversation history cleared by the API. A Python application requests this by calling the beta messages method, naming the beta in `betas`, and describing each clearing strategy as an entry in an `edits` array:

```python
response = client.beta.messages.create(
    model="claude-sonnet-4-6",
    max_tokens=4096,
    messages=[{"role": "user", "content": "Search for news on battery recycling"}],
    tools=[{"type": "web_search_20250305", "name": "web_search"}],
    betas=["context-management-2025-06-27"],
    context_management={"edits": [{"type": "clear_tool_uses_20250919"}]},
)
```

The array sits inside the `context_management` parameter, and the beta feature it controls is called context editing.